**Q: So under vendor-ai-review, having a DPA but no AI addendum isn't always a blocker, and it depends on the use case tier. Correct?**

Correct. The AI addendum gap check in the vendor-ai-review skill of Anthropic's claude-for-legal repository holds that a DPA covers data protection obligations but leaves four things unaddressed: training on your data, model change notification, liability for AI outputs, and incident notification for AI system failures. An AI addendum is the document that carries AI-specific terms.

Use cases are tiered Standard, Elevated or High. The skill treats the gap as acceptable at Standard tier and as a blocker at Elevated or High tier. It recommends requesting an AI addendum or, at minimum, negotiating AI-specific terms into the next renewal.